A payments clerk looks at the Network column of a TRES Finance export and wonders how one address was tagged Tron and another Stellar. The `tres-export-3rd-party-contacts` skill in the TRES Finance plugin infers the network from the address, because the API supplies no network field, and the result is best effort. An address beginning with `KT1` is labelled Tezos (contract), while `tz1`, `tz2` or `tz3` gives plain Tezos. Tron requires a leading `T` with 34 base58 characters. Bitcoin covers addresses starting with `bc1`, `1` or `3` that run 25–62 characters. A leading `r` with 25–35 characters points to XRP Ledger, and a leading `G` with 56 characters points to Stellar. For several of these networks, both prefix and length are part of the rule.